**Q: I'm sketching a table for an internal dashboard. What fields does each spend limit increase request have when I list them with the Claude API?**

In the example response of the beta endpoint `GET /v1/organizations/spend_limit_increase_requests`, each object in `data` has ten fields: `id`, `actor`, `created_at`, `period`, `resolution`, `resolved_at`, `resolved_by`, `spend_summary`, `status` and `type`. The `type` value is `"spend_limit_increase_request"`. A few of the fields, with their example values, look like this:

```json
{
  "created_at": "2019-12-27T18:11:19.117Z",
  "period": "daily",
  "resolution": {
    "type": "decision"
  },
  "status": "approved",
  "type": "spend_limit_increase_request"
}
```

Note that `resolution`, `actor`, `resolved_by` and `spend_summary` are nested objects in the example, so a flat table has to unpack them.